**Side by side: IP allowlist API access in Claude Console and Claude Enterprise organizations**

Both organization types can manage their IP allowlist (the address ranges allowed while the feature is on) through the beta Admin API. They differ in how access is granted.

| | Claude Console organization | Claude Enterprise organization |
| --- | --- | --- |
| Credential family | Admin API credentials | Enterprise Admin API key |
| First step | An individual Console account sets up an organization | The primary owner creates the key in claude.ai, in the organization that owns the list |
| To read | Access token with `org:admin`, Console Admin API key, or a qualifying personal or service account key | `read:ip_allowlist`, `write:ip_allowlist` or `read:org_audit` |
| To replace | Access token | `write:ip_allowlist` |

In the Console, a personal key or service account key qualifies for reading when it isn't scoped to a workspace and its linked account has the admin role. Replacing the list calls for an access token. The SDK and the `ant` CLI take a token from `ANTHROPIC_AUTH_TOKEN` and a key from `ANTHROPIC_API_KEY`, and they send the key when both variables are set, so the key variable has to be unset before the token is used.

In Claude Enterprise, the scope sets the limit. `read:ip_allowlist` covers reading the list. `read:org_audit` covers reading the list plus other organization data. `write:ip_allowlist` is the one scope that permits replacement, and it includes reading. Whatever its scope, the key works only on the list of the organization in which it was created.

Timing differs as well. An added or removed range can take up to 15 minutes to affect traffic, and in Claude Enterprise some connections need more time than that. In either type, watch applications for 403 responses after a write and add any address that was missed.